Helen runs customer success at a software reseller, and her quarterly business review (QBR) is tomorrow. The analysis in Excel is finished. What remains is the part she dislikes: taking screenshots of charts, dropping them into the company template, and checking that the figures are current.

Claude for Microsoft 365, the add-in inside Word, Excel, PowerPoint and Outlook, can carry the Excel work into PowerPoint in one conversation. Helen asks:

```
Take the analysis I just did in Excel and turn it into a three-slide deck for the QBR, using our deck template.
```

The deck builds in her slide master, and its charts are native and editable rather than pasted images, with the updated numbers from Excel. A request such as "Turn this into the steering-committee deck in the client template" works the same way for a different audience and template.